**Worked example: how Datadog and CVS Health connect agents with Workload Authorization Grant**

Datadog and CVS Health both build agents on Claude Managed Agents, and both use Workload Authorization Grant (WAG), an open standard built on OAuth, to connect those agents to MCP servers. Anthropic described both cases on December 8, 2026.

**The Datadog case.** Datadog's agents use WAG to sign in to Datadog's own MCP server and complete tasks for users. A WAG sign-in in general follows four steps:

1. The agent receives its own short-lived credential from its platform. Claude Managed Agents issues WAGs from a credential vault.
2. The agent presents the credential to the authorization server of the system it wants to reach.
3. The authorization server checks that the credential came from a trusted platform.
4. The authorization server returns an access token.

Issuing from the vault lets long-running agents on Claude Managed Agents reach MCP servers without stored API keys. Claude Tag is another platform that can supply the credential in step 1.

**The CVS Health case.** Here the destinations are the company's internal MCP servers. CVS Health added the setup, Claude Managed Agents connected through WAG, to its supported reference architecture. As a result, teams throughout the organization can build agents without an administrator setting up each one by hand.

**What the platform contributes.** In both cases Claude Managed Agents is the agent platform, the party that issues WAGs. Agent platforms issue them so that agents can operate across an organization with access that its security team is able to see and control.